**I'm skeptical of code scanners that test against canned conversations. Does Claude Code's preserved thinking migration look at what my app really sends?**

It does. The first two steps of `/claude-api preserved-thinking-migration`, a subcommand of the `claude-api` skill, are Scope and Find. Scope checks whether your integration is affected, then sends three test requests to confirm that the API reports a deliberate edit. Find captures a few of your own multi-turn sessions and diffs each request against the next. From those diffs it lists every place where your code edits the prefix, meaning the `system` prompt, `tools`, and messages that precede a `thinking` block. The three test requests are real, billed Messages API calls that need your approval.